**The `environment` option in the Voyage AI TypeScript client**

`environment` is an option of Voyage AI's official TypeScript client, a library for obtaining embeddings from Voyage AI models. When your credential is a model API key created in MongoDB Atlas, set this option to the following value:

```text
https://ai.mongodb.com/v1
```

A model API key is the credential you create under **AI Model APIs** in an Atlas project. The value includes the `/v1` path. MongoDB's documentation describes the setting under the heading TypeScript client.